When you want slides or a document produced while you carry on speaking, turn on spoken conversation in a Claude chat and describe the job out loud. Claude gets to work, reports results as the two of you talk, and leaves the finished item in the same chat for you to open. Because this work draws on your usage limits, you may reach them faster than with an ordinary spoken exchange. These are the steps for giving Claude a task in voice mode, which Pro, Max, Ultra and Team plans include and Free and Enterprise plans do not.